**Q: I get `curl: (35) TLS connect error` installing Claude Code on an Ubuntu box, and I want to know the equivalent fix for my Mac too. How do I refresh the certificates?**

Updating the system's CA certificates, the root certificates used to verify servers, is one fix for a failed TLS handshake. On Ubuntu or Debian, run:

```bash
sudo apt-get update && sudo apt-get install ca-certificates
```

macOS works differently. The system curl there uses the Keychain trust store, so updating macOS itself is what updates the root certificates.

Retry the Claude Code install afterward. If the TLS error remains, check whether a corporate proxy that performs TLS inspection is interfering, because in that case the install download has to trust the proxy's CA.